**Settings timing in the Zoom plugin's Electron lifecycle**

The Electron Meeting SDK lifecycle guidance in the Zoom plugin for Claude states that "Settings should be applied before meeting join where possible." Its recommended seven-step sequence reflects this: configuring meeting parameters and settings controllers is step three, after SDK initialization and SDK JWT authentication, while joining or starting the meeting through the meeting service is step four. The phrase "where possible" qualifies the advice.